BigLaw Bench is a proprietary benchmark owned by the legal AI company Harvey. It measures an AI's ability to complete real-world legal tasks, and Harvey tests every model on it. Outputs are graded on two dimensions. Substance includes accuracy, materiality and hallucination rates. Form covers qualities such as tone, length and formatting. Anthropic describes the benchmark in its case study on Harvey's use of Claude.